The fourth build is the one where a team knows everything that's needed and gets it right, according to one startup's account of its practice. The point is not necessarily to discard earlier work: "We just rebuild it: and this time with more clarity." That description of building the same thing again and again comes from Kareem, speaking about Clay under the "Build for rebuilding" rule of "The Claude Code guide for startups," dated August 20, 2026.